The Claude Certification Program has a fixed order of progression: every path to a credential begins with a foundation-level certification and advances to the professional level. Once completed, certifications are recognized with partner badges. Anthropic describes these badges as showing demonstrated expertise in a specific product area.